The DRAFT BRIEF is the instruction that `/math-proof:siege`, the multi-agent skill in the math-proof Claude Code plugin, gives its judge sub-agent once the rounds of questions and answers have concluded. It asks for `DIR/proof.md`, where `DIR` is the run directory. That file has to hold three things: the strongest route to the goal, meaning the most complete argument the attempt found, with its full argument spelled out; a short note on every other route worth recording; and an honest statement of anything that remains a gap.